`getZoomCCChatService()`, `getZoomCCVideoService()`, `getZoomCCZVAService()` and `getZoomCCScheduledCallbackService()` are the service factory methods of the Zoom Contact Center Android SDK, per the Android Reference Map. The map ships in the contact-center skill of the Zoom plugin, a partner-built Claude plugin in the GitHub repository anthropics/knowledge-work-plugins. All four are shown with empty parentheses and appear among the common methods, after the SDK initialization and context calls.